**I'm fairly new to this. My guess is that each hook folder in Anthropic's claude-code-playground repo gives you more than a bare script, like the config to wire it up and some notes too. Is that right?**

Yes, that's right. In the GitHub repository anthropics/claude-code-playground, every hook folder under `claude-code/hooks/` holds three kinds of content. First comes the hook script, or scripts if the hook needs several. Second is the `settings.json` snippet that registers the hook with Claude Code. Third is a README built from the repository's `_template/README.md`, which covers what the hook does, why its authors wrote it and what to watch out for when using it. Keep in mind that the repository shares these as team members' personal setups, offered as-is rather than as recommendations.